A product manager at a charging-network company set up automatic grading for her agent's briefs, and every first draft passes. The revisions she expected never happen.

This is the default failure mode of Outcomes in Claude Managed Agents (beta): a grader that approves everything. The grader is a second agent with the writer's model (`claude-sonnet-5-5` by default in the Claude Cookbook example), and the rubric is her only lever on it. Its wording decides whether anything gets checked.

A criterion like "check that the brief covers demand charges" lets the grader skim, see a paragraph on the topic and confirm it without opening a single cited page. Most first drafts pass on that basis, so the loop never runs. Rewriting it as "open the brief, find the demand-charges section, and confirm it states a $/kW figure or a % of operating cost" forces the grader to produce evidence.